The Flexpa connector for Claude, which brings a user's health records into one place, provides 18 tools. As named in its Claude marketplace listing, they are `fhir_read`, `find_in_record`, `get_allergies`, `get_care_team`, `get_claims`, `get_coverage`, `get_document_content`, `get_documents`, `get_financial_summary`, `get_health_summary`, `get_immunizations`, `get_labs`, `get_medications`, `get_patient`, `get_problems`, `get_procedures`, `get_visits` and `get_vitalsigns`.